Every quarter, a ski resort's operations bot unlinks a Claude setup from seasonal Slack channels and links it again when the season returns. The developer wrote extra code to refresh stored identifiers after each relink, assuming they would change, and also tried to work out the channel from the identifier's characters.

Neither step is useful with the Claude Tag API (beta, Claude Enterprise organizations only). Each link between a Bundle and a Slack channel or workspace is a Bundle target. Its target ID is stable: the same Bundle and the same channel or workspace always produce the same target ID, even after a detach and a new attach. The refresh code can go.

The target ID is also opaque, and it's never the channel's or workspace's own ID. The bot should store it as a plain value and not parse it or swap in a Slack ID.